**Does the TRES contacts import lowercase my addresses or clean up odd characters in names?**

It does neither. The tres-import-contacts skill in the TRES Finance plugin for Claude Code passes each address to `setCustomAccountName` in the case it has in your file, since that mutation accepts addresses as-is. Special characters in contact names are also passed through unchanged, because TRES handles unicode in labels, per the skill. Where it does tidy up is spacing, including the extra spaces around comma-separated tags. A tag cell containing `" Exchange , Custodian "` is trimmed and split into `["Exchange", "Custodian"]` before being sent.